**Remote sessions and the session picker in VS Code**

Remote session support came to Claude Code in VS Code with version 2.1.33, released February 6, 2026. It allowed OAuth users to browse and resume sessions from claude.ai. That version also extended the VS Code session picker, which began showing the git branch and message count and supported searching by branch name.